**Q: We've hooked up a few tools to our setup, and I'm curious what actually gets read. Where does the stakeholder-update skill in Anthropic's Product Management plugin get its material?**

The skill tells Claude to draw on whichever of four tool categories are connected, each for different information. A project tracker supplies the status of roadmap items and milestones, items completed since the last update, items at risk or blocked, and sprint or iteration progress. Chat is searched for team discussions and decisions, blockers or issues raised in channels, and key decisions made asynchronously. Meeting transcription provides recent notes and discussion summaries, plus decisions and action items. A knowledge base is searched for recent meeting notes, decision documents and design reviews. Each pull is conditional on that category of tool being connected.